`OK` is the status a data read returns in the estate-and-tax-brief skill, in Anthropic's Claude for Financial Advisors plugin, even when some of its calls were answered and others returned an error. Its filled fields go into the brief as returned and are never marked pending. A field that the read marks "— not available ([system] returned an error: …)" is written in the brief as "— pending [system]", together with the error that was returned, because an error says nothing about what the system holds.